The `phone:master` scope in Zoom's classic OAuth set includes inbound call blocking for sub accounts' Zoom Phone information. An account's inbound block rules can be added, updated, listed and deleted under it. Further associated APIs are Add an extension's inbound block rule, Mark a phone number as blocked for all extensions, Update a blocked list and List an account's inbound blocked statistics. The Zoom plugin's `classic-scopes.md` in Anthropic's knowledge-work-plugins repository lists each of them.